**I've worked with open fonts for a while and know some have protected names. Which fonts in the anthropics/skills third-party notices carry that kind of restriction?**

Five of the fonts listed under the SIL Open Font License v1.1 (OFL) in the THIRD_PARTY_NOTICES.md file of Anthropic's anthropics/skills repository have a Reserved Font Name. The OFL defines that term as any name specified as such after the copyright statement, and it allows bundling or redistributing the fonts with software provided that derivative works do not use reserved names. Erica One reserves "Erica One", Italiana reserves "Italiana", Libre Baskerville reserves "Libre Baskerville" and Lora reserves "Lora". IBM Plex Mono, copyright 2017 IBM Corp., is the one whose reserved name differs from its listed name: it reserves "Plex".